**An empty server after a restart**

You create a few agents on a freshly installed self-hosted Claude Managed Agents server, run some sessions, restart the server, and find nothing left. The cause is the default setup, in which the server has only memory to hold agents, sessions, session history, and similar data. A restart wipes that memory. The missing piece is a database: once you set one up, the server stores this data there.